**We deleted an RBAC Group, but its ID still shows up in `rbac_group_order` for Claude Code managed settings. Shouldn't that list hold only active groups?**

It isn't limited to active groups. The `rbac_group_order` field returned by `GET /v1/organizations/claude_code/managed_settings/configuration` is an array of strings containing the ID of every RBAC Group with settings, and deleted groups are included. The IDs look like `rbac_group_012rppKaSVsmTo6NqRDXQXNF` and are sorted with the highest precedence first. Seeing an ID in the array therefore doesn't prove that the group still exists. The endpoint is in the Claude Code Managed Settings API, a beta for Claude Enterprise organizations only.